`thinking: {"type": "adaptive"}` is the first of four changes for Messages API code that ran without thinking and is moving to Claude Sonnet 5.6. Omitting the field works too. The second change is starting at `low` effort, the third is raising `max_tokens`, and the fourth is handling thinking blocks in responses. A request that had `max_tokens=4096`, thinking off and `high` effort becomes this in Python:

```python
client.messages.create(
    model="claude-sonnet-5-6",
    max_tokens=20000,
    thinking={"type": "adaptive"},
    output_config={"effort": "low"},
    messages=[{"role": "user", "content": "..."}],
)
```